The **Keys** section of the claude.ai API settings page (**API** under **Organization settings**) is where a Compliance Access Key is deleted. These keys for the Claude Compliance API do not expire on their own, so deletion is how you retire one. Console Admin API keys are managed elsewhere: remove them on the Admin keys page of the Claude Console, at `platform.claude.com/keys/admin-keys`.